A systems administrator at a furniture factory is asked to support a new integration. He has two questions: does he need to install something first, and what will he be handed at the end?

The `custom-connector` skill in the Claude for Manufacturing plugin requires no connector of its own. It reads whatever the target system exposes, which may be an existing MCP server, a documented API, a database view, a Zapier connector, or a scheduled export. What it produces depends on the tier, meaning which rung of its ranked list of access methods the system actually supports. The deliverable is one of five things: setup instructions, a wrapper, a view definition, a Zap specification, or an export specification. The administrator learns which one applies only after the skill has worked out what his particular system supports.